# Briefing: Starting, Formatting and Querying Productivity Plugin Memory

**Subject.** The memory-management skill belongs to Anthropic's productivity plugin in the GitHub repository anthropics/knowledge-work-plugins. It stores workplace shorthand in a working-memory file, `CLAUDE.md`, and a fuller directory, `memory/`.

**Getting started.** Memory is bootstrapped with one command:

```
/productivity:start
```

It initializes memory by scanning four kinds of material: the user's chat, calendar, email and documents. From these it pulls out people and projects and starts building the glossary.

**How the files are written.** The skill sets conventions for what gets stored. Terms in `CLAUDE.md` are set in bold for scannability. Filenames use lowercase letters and hyphens, as the sample `project-phoenix.md` does. Nicknames and alternate names are always captured. The glossary uses tables to make lookup easy, as in this excerpt of made-up data that also shows an alternate name:

```markdown
## Nicknames → Full Names
| Nickname | Person |
|---|---|
| Todd | Todd Martinez (Finance) |
| T | Also Todd Martinez |
```

**Asking what is known.** A user can query memory with "who is X" or "what does X mean". The skill tells Claude to consult `CLAUDE.md` first and then turn to `memory/` for full detail. For a name or term that has not been recorded in either place, the skill supplies the wording of the response: "I don't know what X means yet. Can you tell me?"